**Q: I'm writing an MCP server that emits an event whenever an email arrives. I figured I'd include the whole message so the agent has everything up front and saves a round trip. Good idea?**

SEP-3415, the MCP Events extension proposal created 2026-10-05, advises the opposite. Servers SHOULD keep event payloads minimal: enough to identify and triage the event, and not the full content. For an email event, that means the sender, the subject and a message ID, with the body left out. When the client does need the full message, it fetches it with a tool. Small payloads reduce PII exposure in event infrastructure such as logs, queues and buffers, and they limit the surface available for injection attacks.